`computer_toolset_20260801` is the toolset version that Anthropic introduced when the computer use tool left beta. Anthropic announced it in the claude.com changelog, in an entry titled "Computer use tool is now generally available." The entry stated that the tool was out of beta and came with this new toolset version, so the identifier marks the generally available form of computer use on the Claude API.